A veterinary-scheduling tool is gaining a feature that drafts appointment reminders with Claude. The developer signed in earlier with a token whose only scope is `org:admin`, and he figures the most powerful credential on hand should cover the drafting too.

It won't. That token manages the organization, and with only that scope it can't call Claude. An Admin API key can't call Claude either, since it works with the APIs that manage and report on an organization, such as the Admin API and the Compliance API.

The reminders need a Developer API key, the kind that works with the APIs that call Claude, such as Messages, Files, and Managed Agents. The Claude Console uses a shorter label for it: a Developer API key appears there simply as an "API key", and these keys are listed on the **API keys** page.